**Q: My MCP tool's Markdown output is basically a dump of the API response, epoch numbers and all. What should a readable version look like?**

The Python MCP server guide in Anthropic's mcp-builder skill (anthropics/skills repository) gives five rules for tool responses in Markdown, its human-readable format. Use headers, lists and formatting for clarity, and group related information logically. Convert timestamps into a form people can read, such as "2024-01-15 10:30:00 UTC" instead of an epoch value. Show display names with their IDs in parentheses, as in "@john.doe (U123456)". Finally, leave out verbose metadata: the guide's example is a profile image, where you show only one URL rather than every size.